Firmware engineers at a sensor company have Claude Mythos 5.2 write device drivers from long register maps. The output stops partway through a file, the company's infrastructure is on AWS, and regenerating from scratch wastes the code already written.

Resumable Messages (beta, `resumption-2026-10-08`) let Claude continue such a turn: the API can pause it and return a resumption token, which the client sends back with the complete blocks.

For Claude Mythos 5.2, AWS has a single route to the feature, which is Amazon Bedrock (bedrock-runtime). Calls must use InvokeModel, not Converse, and the feature isn't available in AWS GovCloud. The other two AWS options don't cover this model. Amazon Bedrock includes only Claude Mythos 5.1 and Claude Mythos 5 from that family, and Claude Platform on AWS includes no Claude Mythos model for Resumable Messages.